Counting a file's Claude tokens from a shell takes one command and no SDK code. The file goes into a user message as `"@./CLAUDE.md"`, the model ID matches the one planned for inference (`claude-opus-5-6` below), and the token count is picked out of the response with `--transform input_tokens`. The tool is the `ant` CLI, and its subcommand is `messages count-tokens`.

```sh
ant messages count-tokens --model claude-opus-5-6 --message '{role: user, content: "@./CLAUDE.md"}' --transform input_tokens -r
```